A genealogy app searches scanned parish archives, and a search can drag on. The developer is happy for the assistant to pause for results, but wants no single pause to exceed ten minutes, and is unsure what to put in the request.

The wait tool, part of async tools on the Claude Messages API, is what Claude calls when it has nothing to do until a slow result arrives. This entry in `tools` declares it with a 10-minute limit per wait:

```json
{ "type": "wait_20261101", "name": "wait", "max_wait_seconds": 600 }
```

Two of the fields are fixed: `type` is always `wait_20261101`, and `name` is always `wait`. The third, `max_wait_seconds`, is optional and may be dropped. The API tells Claude the 600 but doesn't enforce it, so the app runs the timer. The entry needs no beta header and works on Claude Opus 4.8 and newer models; older models return a 400 error.